**What are my options for authenticating to Claude in Amazon Bedrock?**

*I'm reviewing the design for a new service on `bedrock-mantle`. How many ways are there to authenticate, and is one favored?*

Claude in Amazon Bedrock supports three paths:

1. **Bedrock service role.** This is the recommended path. It uses AWS-managed keys and gives the most secure, long-lived access.
2. **IAM assumed roles.** These give identity-federated access, with sessions capped at 12 hours.
3. **Bearer tokens.** AWS calls them Amazon Bedrock API keys. They are the least preferred of the three and are meant for software that can't sign requests.

Pick according to your security requirements. Bearer tokens rank last because AWS advises signing requests with temporary AWS credentials wherever that is possible.